A startup founder running a coding agent on AWS wants one screen showing how busy it is, how hard its storage is working, and whether its sessions succeed. He deployed from Anthropic's riv2025-long-horizon-coding-agent-demo repository, which was built for the AWS re:Invent 2025 demo and is no longer maintained. The infrastructure README suggests creating custom CloudWatch dashboards and names four things to put on them. The first is CPU and memory utilization for ECS, where the agent's container runs. The second is throughput and IOPS for EFS, the persistent file storage. Third come the custom metrics `SessionSuccess` and `SessionDuration`, which match his question about sessions. The fourth is log insights queries. The README presents these dashboards as something the operator creates.